# The mcpdod bearer token

The bearer token is the credential that `mcpdod`, the connection daemon of the MCP Inspector's mcpdo tool (v2), demands on every request. No unauthenticated request path exists. The daemon compares tokens in constant time and rejects any request line larger than 1 MiB. When a command presents the wrong token to a live daemon, the command fails loudly, and it never replaces the daemon that is already running.